Claude's saved notes survive after a Claude Tag session is deleted for inactivity, and so do the pages that session published as artifacts. Messages and files in Slack stay, along with network events and the scheduled or run-once tasks known as routines. While a routine is on, its ongoing session isn't removed either. All of these are outside what the Enterprise plan's **Retention period for Claude Tag sessions** setting deletes.